A developer working with an identifier such as `claude-mythos-5`, the Claude API ID for Claude Mythos 5, may need to know how aliases and pinned snapshots behave alongside model IDs. Claude Platform explains all three concepts in one place. That explanation is at https://platform.claude.com/docs/en/about-claude/models/model-ids-and-versions, on the page titled "Model IDs and versioning".